**Q: I want my Python virtualenv active for every shell command Claude Code runs. Is there a clean way to make the activation stick?**

Point `CLAUDE_ENV_FILE` at a shell script that performs the activation. Before each Bash command, Claude Code runs that script's contents in the same shell process as the command, so whatever the script exports is visible to it. Persisting virtualenv or conda activation across commands is exactly what the variable is for.

```bash
echo 'source /home/you/project/.venv/bin/activate' > /home/you/claude-env.sh
export CLAUDE_ENV_FILE=/home/you/claude-env.sh
claude
```

If you set the variable under `env` in a settings file instead, write the absolute path, since `~` and `$HOME` aren't expanded there. From Claude Code v2.1.296, PowerShell commands also receive the file's variables, but only under certain conditions.